**Reading a model comparison row, cell by cell**

Anthropic summarizes Claude Mythos 5.2, its model for verified organizations, in a row like this:

| Context | Max output | Latency | Thinking | Default effort | Knowledge cutoff |
| :-- | :-- | :-- | :-- | :-- | :-- |
| 1M | 128K | Moderate | Adaptive (always on) | `high` | Jun 2026 |

**1M** counts tokens. On the current tokenizer, introduced with Claude Opus 4.7, that is roughly 555k words or 2.5M Unicode characters. Models before Opus 4.7 fit about 750k words in the same count. Input can be text and images, and output is text only.

**128K** applies to the synchronous Messages API. Batches can reach 300k output tokens with the beta header `output-300k-2026-03-24`, but the models listed for it are Claude Opus 5.5, Opus 5, Opus 4.8, Opus 4.7, Opus 4.6, Sonnet 5.5, Sonnet 5, Sonnet 4.6 and Haiku 5.5, with no Mythos 5.2.

**Moderate** is relative to the current lineup and is shared with Claude Fable 5.2 and Claude Opus 5.6. Claude Sonnet 5.6 is Fast and Claude Haiku 5.5 is Fastest. Prompt length, output length and thinking effort all change actual latency.

**Adaptive (always on)** means the model decides how much to think. Fable 5.2, Opus 5.6 and Sonnet 5.6 show the same entry, and Haiku 5.5 shows "Adaptive" alone.

**`high`** is the effort parameter's Claude API default, matched by Fable 5.2. The other three models default to `medium`.

**Jun 2026** is the reliable knowledge cutoff, the date through which knowledge is most extensive and reliable. The training data cutoff of Mythos 5.2 is also June 2026. Fable 5.2 and Haiku 5.5 share this reliable cutoff, and Opus 5.6 and Sonnet 5.6 reach October 2026.